The financial services plugins activate automatically once they are installed in Cowork, a mode of the Claude Desktop app. Their Skills, which are task capabilities such as `/comps [company]` for a comparable company analysis, are applied when relevant. Manual invocation is also available during a Cowork session, and there are two ways to do it: typing `/` or clicking the "+" button.